`BetaTelemetryDestinationStateParams` is the type for the state a caller sets on a telemetry destination in the Claude API's beta Telemetry Destinations endpoints. The state is given by `type` alone. A caller can't set the `reason` of a disabled state, since only the API sets that field.

```
BetaTelemetryDestinationStateParams = BetaTelemetryDestinationStateEnabledParams or BetaTelemetryDestinationStateDisabledParams
```